When Claude's response to a long, heavily constrained prompt keeps breaking some of the rules, the developer does not have to keep fighting inside that one prompt. An alternative is to send the full prompt anyway, treat the reply as an imperfect draft, and then make another request that tells Claude exactly what to revise. This draft-then-revise sequence of two requests is the two-step chaining approach.